Unusually long bars on a chart of product rollout time led one Claude Code team engineer to form a hypothesis, and Claude's check showed the hypothesis was false. The chart was updated once, during that check, and never again. Kevin Martin's "How the Claude Code team uses Artifacts" presents this timeline artifact, which Claude built so the engineer could see where rollout time goes, as a case of an ephemeral artifact used for hypothesis testing.